**Self-test: true or false on Claude Managed Agents sessions in PHP**

Judge each statement about the beta Managed Agents session API in the Anthropic PHP SDK, then read the answer.

**1. A `streamStream()` call on the default client returns once the agent has produced some output.**
False. The default PSR-18 client buffers the response, and a session's event stream is open-ended, so the call never comes back. A streaming Guzzle transporter is required for it.

**2. Tool confirmations have their own SDK method, separate from user messages.**
False. Both go through `$client->beta->sessions->events->send($session->id, events: [...])`.

**3. The `events` argument of that method accepts only typed objects.**
False. A plain array such as a `user.message` event works, and so does a typed object such as the result of `ManagedAgentsUserToolConfirmationEventParams::with(...)`.

**4. A tool call can be evaluated as `ask` under the `auto` permission policy.**
True. The evaluated permission `ask` means that the call is paused for your decision, and it arises in two situations. Either the policy is `always_ask`, or it is `auto` and reached no determination for that call.

**5. The following line is safe when a `session.error` event lacks an error object.**

```php
printf("\n[Error: %s]", $event->error?->message ?? 'unknown');
```

True. The nullsafe operator handles the absent object, and the fallback prints `unknown` when no message exists.

**6. The streaming loop should break as soon as it prints that error.**
False. In the PHP streaming loop pattern the error is reported and iteration continues. The exits are status events: `session.status_terminated`, or `session.status_idle` with a stop reason type other than `requires_action`.